`anthropic[bedrock]` is the pip extra behind both Amazon Bedrock clients in the Anthropic Python SDK. One install covers the two classes, which differ in the endpoint that they work with. `AnthropicBedrockMantle` goes with the `bedrock-mantle` endpoint. `AnthropicBedrock` goes with the `InvokeModel` API on the `bedrock-runtime` endpoint.

```bash
pip install "anthropic[bedrock]"
```

```python
from anthropic import AnthropicBedrockMantle  # bedrock-mantle
from anthropic import AnthropicBedrock  # InvokeModel on bedrock-runtime
```